The moderation prompt in the Claude Cookbook recipe "Building a moderation filter with Claude" (published March 3, 2024) closes with the user's text and an instruction that fixes the output format:

```text
<user_text>{{USER_TEXT}}</user_text>
Based on the guidelines above, classify this text as either ALLOW or BLOCK. Return nothing else.
```

To use it, a developer replaces the `{{USER_TEXT}}` placeholder with the actual text and sends the prompt through the Claude API. The response should be either "ALLOW" or "BLOCK", which indicates how to handle the text under the guidelines given earlier in the prompt.